**I added allow rules for two skills in Claude Code, expecting an allowlist, but Claude still reaches for other skills. Did I get the syntax wrong?**

Your syntax may be fine; allow rules just aren't an allowlist. An allow rule skips the permission prompt for the skill it names and does not confine Claude to those skills. Blocking a skill takes a deny rule.

```text
# Allow rules: skip the prompt
Skill(commit)
Skill(review-pr *)

# Deny specific skills
Skill(deploy *)
```

Two patterns are available. `Skill(name)` is an exact match, while `Skill(name *)` is a prefix match that accepts any arguments. In the example, `commit` and `review-pr` run without a prompt, and `deploy` is denied whatever arguments come with it.